**Removing a member from a Claude Enterprise organization**

Removing a member from a Claude Enterprise organization makes that person's seat available to assign to someone else. It does not change the total seat allocation, and it does not change the bill. Removing a member and reducing the seat count are different actions; to reduce the bill, the organization has to reduce its total seat allocation.